**Trying to upload the scvi-tools skill in Claude.ai, but there's no Add option and I can't even find skills. Is my account broken?**

Check one setting first. If you are an individual Claude.ai user and don't see skills or Add, search Settings for "Code execution" and make sure it is turned on. The exception is a Team or Enterprise plan, where the step to take is contacting your team admin. Once skills and Add are visible, finish adding the scvi-tools skill, the scVI-Tools skill bundle for single-cell analysis: open skills in Claude, select Add, choose the upload option and select the skill ZIP file you downloaded.